Priya, a platform engineer, invites an outside contractor into her team's Slack channel as a guest. The next morning Claude can't reach the internal service it used yesterday.

Her team uses Claude Tag with a federated connection, meaning a gateway, AWS role, Google Cloud identity, or authorization server connected through **Federated agent access**. Such a connection can fail in a channel that includes a Slack guest, is shared with another company (Slack Connect), or is shared across workspaces in an Enterprise Grid. Claude may report errors such as these:

- HTTP 502: `injection failed: this connection isn't available in this channel`
- HTTP 502 with a reason that includes `no identity token was issued`
- HTTP 403: `denied by policy: proxy-supplied org credentials, header values, and re-routing are not available to channel-scoped sessions`
- HTTP 403 beginning `request blocked: no rule`

Priya checks the channel's guests and sharing first.